**Questions and Answers: What Supports the Amazon Location Service Plugin**

*What is the plugin?*
Amazon Location Service is a plugin in the Claude plugin marketplace on claude.com. It helps developers integrate geospatial features, such as maps and routing, into applications using Amazon Location Service.

*Does it rely only on bundled material?*
No. Alongside the documentation and guides that it carries, the plugin has live API access, which it gets by connecting to the AWS MCP server.

*Which subjects does its reference documentation cover?*
The listing names three: authentication setup, SDK integration patterns, and the avoidance of common pitfalls.

*Which practices does it put forward?*
The plugin's listing says that it emphasizes best practices and gives two examples, each with a stated benefit. Using resourceless operations is meant to reduce deployment complexity. Using the bundled JavaScript client is meant to make web integration simpler.

*How do the two practices differ in what they address?*
They target different parts of a project. The recommendation on resourceless operations concerns deployment, while the recommendation on the bundled JavaScript client concerns integrating the service on the web. The listing presents them as examples of the best practices that the plugin emphasizes rather than as a complete list.